**Uploaded a file, got an ID back. How does the Managed Agents session actually see it? TypeScript.**

Mount it when you create the session. With Claude Managed Agents (under `client.beta` in the TypeScript SDK), `client.beta.sessions.create` accepts a `resources` array. A file entry has three fields: `type: "file"`, the `file_id` from your upload, and a `mount_path` saying where the file is mounted.

```typescript
const session = await client.beta.sessions.create({
  agent: { type: "agent", id: agent.id, version: agent.version },
  environment_id: environment.id,
  async_tools: { type: "enabled" },
  resources: [{ type: "file", file_id: file.id, mount_path: "/data.csv" }],
});
```

Here `file` is the result of `client.beta.files.upload`, while `agent` and `environment` are objects you created earlier. The `resources` array travels in the same request as `agent`, `environment_id` and `async_tools`.